During an incident at a travel-booking company, an Owner revoked the certificate authority (CA) of the MCP tunnel that links Claude Enterprise to an internal fares server. Calls now fail, and a developer suggests the quickest fix: put the same CA back. The trouble is that the `data/` directory of the Docker Compose install was copied to a machine that an outsider may have reached.

That CA must not be added again. An Owner can re-add a revoked CA in general, but never when its private key could be exposed, and `data/` is a directory that can hold the key. An intruder who has a certificate's private key and the connect token can run a proxy that Anthropic trusts and read the company's requests. Possible exposure of a CA key calls for the full compromise response: archive the tunnel, then set up a new one with new tokens and a new CA.